`container` is a top-level object in a Claude API response, included when Claude runs code with the code execution tool. It describes the sandbox where the code ran, giving the container's `id` and its `expires_at` timestamp. The same word names a top-level request parameter. Put the `id` from the response into the `container` parameter of a later request, and that request keeps using the same container.